Looking at an archived credential in a Claude Managed Agents (beta) vault, you can no longer get at its secret, yet you can still tell which MCP server or which named secret it was for. You can also register a new credential for that same target, because archiving released it. The field that stays readable and becomes available again is the credential key: `mcp_server_url` or `secret_name`.